# Worked example: granting a Claude Tag Bundle access to GitHub repositories

A team wants its Claude Tag Bundle to give Claude write access to `acme/api` and `acme-labs/*`, and read-only access to `acme/docs`. The Claude API's beta endpoint Update Bundle Repositories replaces the repositories that a Bundle grants, so one POST does the job. `$BUNDLE_ID` holds the Bundle's identifier, a string that starts with `capp_`.

```bash
curl https://api.anthropic.com/v1/organizations/claude_tag/bundles/$BUNDLE_ID/repositories \
    -H 'Content-Type: application/json' \
    -H 'anthropic-version: 2026-10-21' \
    -H 'anthropic-beta: experimental-claude-tag-2026-10-21' \
    -H "Authorization: Bearer $ANTHROPIC_API_KEY" \
    -d '{
          "read_only_repositories": [
            "acme/docs"
          ],
          "repositories": [
            "acme/api",
            "acme-labs/*"
          ]
        }'
```

The `repositories` array carries the write grants, and `read_only_repositories` carries the read-only ones. The call answers with status 200 and a `BetaClaudeTagBundleRepositories` object:

```json
{
  "bundle_id": "capp_011CZkZjLP1cWxj5EtMmdgbq",
  "read_only_repositories": [
    "acme/docs"
  ],
  "repositories": [
    "acme/api",
    "acme-labs/*"
  ],
  "type": "bundle_repositories"
}
```

The response names the Bundle in `bundle_id`, shows the two lists, and marks its kind with `"type": "bundle_repositories"`.

## A side effect of the `owner/*` entry

A Bundle can hold access that a read of its repositories does not return. An update normally leaves such access as it is. Adding an entry of the form `owner/*` is the one exception: it removes access to a repository that Claude's GitHub App no longer reaches in that GitHub organization. If `acme-labs/*` is new to this Bundle's write list, the request above drops access to any `acme-labs` repository that the GitHub App has stopped reaching, even though a read would not have shown that access.